**Q: I saw someone mention a "Latest" option in Claude Desktop. What is that?**

Latest is an opt-in release channel for Claude Desktop, which Anthropic announced in the Claude changelog on November 17, 2026. A release channel decides which builds of the app you receive. On Latest, builds arrive more frequently, so fixes and improvements reach you sooner than they do on the other channel, Stable. The cost is reliability: Anthropic says that Latest builds can be less reliable. The choice is therefore between getting changes earlier on Latest and staying on Stable, which remains the default.